Tearing out the same kind of scaffolding over and over, each time a model outgrew the harness built around it, taught one engineering team to hold back and wait rather than patch every gap. The team was Ramp's, and its CTO, Rahul Sengottuvelu, described the lesson to Boris Cherny on Office Hours: build for whatever model is coming next, or the model after that. His qualification was that Ramp does this imperfectly, because the product has to work now for the company to have a business at all.